**Creating a key for the Claude Compliance API**

*Question:* Our Primary Owner just turned on the Compliance API for our Claude Enterprise organization. I'm an Owner, not the Primary Owner. Can I make the key myself, and where would I do that?

*Answer:* You can. Open Organization settings > API, the same page where the Primary Owner enabled the Compliance API, find the Keys area, and click "+Create key". As an Owner, the key you create is limited to your own organization. If you need one that reaches further and your parent organization is enrolled in Centralized Management, a parent Owner creates keys covering every linked organization at admin.claude.com > API keys.